**`Your organization's policy isn't fully applied on this computer`**

This text opens the message that Claude Desktop (5.1231.0 or later) shows in a Code session when the device's Claude Code managed settings replace the organization's Claude Desktop policy and lack one of its limits. The message goes on to name the missing limits, for example `sandbox.enabled: true`. Some values, such as folders, commands, and addresses, are left out, so an administrator has to look those up in the configuration. Sessions in the Claude tab never display the message.